Priya coordinates a university research lab and is setting up an agent that should start working as soon as each session opens. She wants to know what kinds of things she can hand it at that moment.

Her tool is the Anthropic Terraform provider, where the `anthropic_beta_deployment` resource has a required `initial_events` list: the events sent to each session immediately after creation, at least 1 and at most 50. An entry in the list offers three optional attributes. `system_message` appends text-only system content. `user_define_outcome` states a task, with a rubric for grading it. `user_message` carries content blocks for a user message.

For a plain request, Priya picks the last one:

```terraform
initial_events = [
  {
    user_message = {
      content = [
        { text = { text = "List this week's instrument bookings." } },
      ]
    }
  },
]
```